**I'm on a Mac with Docker Desktop and can reach my OpenShell gateway fine on its published port. How come the sandboxes can't?**

The two sides are looking at different loopbacks. Anthropic's claude-quickstarts openshell-policy project found that, with NVIDIA OpenShell 0.1.2's docker driver on Docker Desktop for macOS, each sandbox's supervisor container used host networking and dialed the gateway at `127.0.0.1:<port>`. On Docker Desktop that address is the loopback of the Linux VM, not of the Mac. A gateway published on a host port, as in `deploy/docker/`, was reachable from the Mac but not from the supervisors. The supervisors could reach it only if the gateway also ran on the VM's host network, and then the Mac could not. The project reported that OpenShell's docs did not cover this.